**Q: I'm new to MCP. If an extension is labelled Experimental or Beta, can I assume each change has been checked by the core team for security problems?**

No, and the Model Context Protocol's SEP-3392 (Extension Lifecycle, created 2026-09-25) names this as a risk. Experimental and Beta extensions iterate with approval from their Extension Maintainers only, without Core Maintainer review. As a result, an insecure design can be implemented before anyone with security expertise has read it. The SEP lists controls for this: extensions are disabled by default, entering Beta or Stable needs an Extensions Track SEP, a Core Maintainer approves the move into a Beta or Stable directory, Stable changes wait for a core protocol revision, and Core Maintainers can archive an extension at any stage.